**How do I find out how many artifacts my organization created on a particular day through the Claude API?**

Call the Get Artifact Activity endpoint with an HTTP GET to `https://api.anthropic.com/v1/organizations/analytics/artifacts`, and put the day you want in the `date` query parameter. The value is a UTC date in YYYY-MM-DD format, such as `date=2026-09-01`, and it can be no earlier than 2026-01-01. Data usually arrives with a 1-day lag, though this varies by query, and the figures may be revised by a few percent over the following days. If you ask for a date that is too recent, the error names the latest day available. Your API key needs the `read:analytics` scope.